The message `waits for an open run` may show up in the server log after a self-hosted Claude Managed Agents server crashes during a risk detection check. The interrupted check blocks new checks. It clears 20 hours after it started, and the log can keep showing this message until then. Waiting is the fix, because turning risk detection off and on doesn't clear the check.